**I finished verifying our Claude Enterprise MCP tunnel and the last setup heading says "Clean up." Am I supposed to do that now?**

Not if you plan to keep using the tunnel. Clean-up here means removing the tunnel, and you do that only when you don't need the tunnel anymore. It isn't a routine final step of the installation.

After the connection check passes, an Owner has added the custom connectors, and a real tool call shows `200` or `202` in the `mcp-proxy` log, the tunnel works and you leave it in place. Removing the tunnel is also different from revoking the setup token. With the **Setup token** option, you revoke that token as soon as setup passes, because a running install doesn't need it.